Gareth, a warehouse operations manager, wants Claude to read shift reports stored in SharePoint. Each time he tries to link his work account, Microsoft asks him to verify, he does, and he lands back on the sign-in screen. After four rounds he gives up and starts pasting the reports in by hand.

What he was setting up is Claude's Microsoft 365 connector. When Microsoft repeatedly asks for verification or returns the user to sign-in, a Conditional Access policy may be blocking the connection. The person to involve is the organization's Microsoft Entra administrator. Gareth should ask that administrator to read "Conditional Access is blocking the connection" in the Claude help center, at https://support.claude.com/en/articles/12542951-set-up-the-microsoft-365-connector#h_c7635fb6e2. A policy is a possible cause of this loop and not a certain one, so he describes the symptom in his request.